A device administrator pushed settings that point Claude at the company's cloud provider and assumed they were locked. Then a salesperson mentioned signing in to claude.ai from the same app.

That is expected in Claude Desktop on third-party (3P), the deployment mode that routes inference through a provider you configure. End users can't edit a configuration that device management (MDM) delivers, but they have two ways to leave it. They can switch to standard Claude Desktop by signing in to claude.ai. On Claude Desktop 2.37337.0 or later, a user who signs in to any organization that uses the admin console can also move the device to that organization's configuration.

To prevent both changes, the administrator restricts the device to a single deployment mode, Claude Desktop on 3P, in the MDM profile.